Canopy's DynamoDB design, given in the build plan in Anthropic's archived `riv2025-long-horizon-coding-agent-demo` repository, is a single table with composite keys, meaning a partition key (PK) combined with a sort key (SK). The plan lists the allowed forms for the sample project management app:

```
PK: PROJ#{projectId} | ISSUE#{issueId} | SPRINT#{sprintId} | USER#{userId}
SK: METADATA | ISSUE#{issueId} | COMMENT#{commentId} | ACTIVITY#{timestamp}
```

The form `ISSUE#{issueId}` appears in both lists.